**Q: I'm reading `stderr` from `Bash` results in the Python Agent SDK to catch a script's error messages, and they aren't there. Where did they go?**

They are in `stdout`. In the built-in `Bash` tool's output, the command's standard output and standard error arrive merged into one interleaved stream under the `stdout` key. The `stderr` key serves another purpose: it holds notices that the tool itself adds, not what the command wrote to standard error. An empty `stderr` therefore says nothing about whether the script printed errors. Search `stdout` in the value you read from `UserMessage.tool_use_result`.

```python
command_output = result["stdout"]  # command's stdout and stderr, interleaved
tool_notices = result["stderr"]    # notices added by the Bash tool
```